After every client call on Zoom, a bookkeeper writes up what was agreed, and later she has to reread those write-ups and her own notes. She wants to know whether Claude's Zoom connection has anything for files and notes, or whether it deals only with meetings and recordings.

Zoom for Claude, the connector listed in the Claude marketplace, has five file and note tools:

```
create_new_file_with_markdown
get_file_content
hub_create_file_from_content
hub_get_file_content
my_notes_get_note_content
```

Going by their names, two create files: `create_new_file_with_markdown` and `hub_create_file_from_content`. Two get a file's content: `get_file_content` and `hub_get_file_content`. The last one, `my_notes_get_note_content`, is named for getting the content of a note. So the answer to her question is yes, and capturing notes is also one of the uses that the connector's listing describes.